**Will a network blip make my user see the same approval prompt twice?**

*If my Python client for Claude Managed Agents (beta) rebuilds everything on reconnect, I'd expect duplicate prompts and tool runs.*

Anthropic's reference custom tool loop (Python 3.11+, `anthropic` 2.19.0+) avoids that by keeping its task table. Each reconnect resets only the state derived from events:

```python
seen.clear()
calls.clear()
states.clear()
done = False
async for event in sessions.events.list(session.id):
    track(event)
update_tasks(group)
```

`track` rebuilds that state. `update_tasks` starts or cancels tasks only after the full history has been replayed. Tasks are keyed by step and call ID, so a prompt or tool run whose step still applies carries on and is not started again.

A process crash is different: a tool that was running when the process died runs again, so make your tools safe to repeat.